**`<USER_PROFILE_ID>` in the EFS key instructions**

`<USER_PROFILE_ID>` is a placeholder in `customer-key-setup.md`, the file that tells an Enterprise Frontier Safeguards (EFS) customer how to create their own key. The platform swaps every occurrence for that customer's user profile ID, a value such as `uprof_011CZkZCu8hGbp5mYRQgUmz9`. Paired with the organization ID, it ties the key to the customer's account with the platform. Filling in the IDs isn't the whole job: the platform on Claude Platform also adds where the customer should send the key details once the key exists.